**Both injection locations are on for a new credential**

A newly created vault credential in Claude Managed Agents (beta) can turn out to inject its secret into headers and bodies alike. That is the result when the create request says nothing about the location. Patching it with `{"header": true}` alone does not turn bodies off, because updates touch only the fields they contain. The fix is to spell out both fields of `injection_location` (`injectionLocation` in Java and PHP, `InjectionLocation` in C# and Go), as in `{"header": true, "body": false}`.